Priya runs implementation at a payroll software firm. Every new client needs a single place to find setup steps, and her sales colleagues want something similar for prospects still deciding whether to buy. She also loses track of which clients have stalled halfway through setup.

The Valuecase App, listed on the Claude marketplace, is aimed at this kind of work. Its listing gives its purpose in one line: "Create customer onboarding portals and digital sales rooms, update action plans, and track client onboarding progress." That matches each of Priya's needs. Onboarding portals serve her new clients, digital sales rooms serve the prospects, and action plans and progress tracking address the stalled accounts. To start, she opens the Valuecase App page on the Claude marketplace and selects "Add to Claude".